**Tool names for recurring charges in the Copilot Money connector?**

There are four in the Copilot Money connector for Claude: `get-recurrings`, `get-recurring-payments`, `get-recurring-key-metrics`, and `get-recurring-aggregated-key-metrics`. Note that `get-recurrings` ends in an s, while the other three begin with the singular `get-recurring-`. One of the example questions Copilot Money gives for the connector is which subscriptions renewed this week. Like the rest of the connector, these tools are currently read-only and view your Copilot Money data without changing it.